**Prefix check: who has nothing to change**

The prefix check applies to requests that send thinking blocks back to Claude models with preserved thinking, yet several setups need no work for it. One is having Claude Code, claude.ai, or Claude Managed Agents manage the conversation history. Another is having the Claude Agent SDK manage the history, but only while the system prompt given to the SDK stays the same. An application that calls no model with preserved thinking also has nothing to change.